**Q: I locked a setting for our Analysts directory group in Claude for Government, yet it stopped applying to a few analysts after someone configured another group. I thought locks were permanent?**

A group lock doesn't hold anyone on that group's settings. Only one group applies per person, and once a higher-priority group gains configuration for someone, meaning any setting set or locked for it, that group displaces the lower-priority one. All the lower group's settings, locked ones included, then stop applying to that person. Those analysts probably also belong to the newly configured group, and it ranks higher. The same kind of switch can happen when a group's last setting is removed, when the priority order changes, or when someone's memberships change in your identity provider.